Tidying her session list in VS Code, a technical writer looks for the option she used to remove old Claude Code conversations and can't find it. She also wants a quick way to see which model she is talking to.

In Claude Code 2.1.257, the VS Code extension changed "Delete session" to "Archive session". Archived sessions move to a collapsible "Archived sessions" group at the bottom of the list, and an Unarchive action brings one back.

That release also added a model pill, a small label in the input footer that shows the current model. Selecting it opens the model picker, which has an Effort row and a "More models" page. She archives the old conversations and checks the footer for the model.